**Who decides when a Claude model retires on Bedrock**

The dates on which a Claude model becomes deprecated or retired on Amazon Bedrock don't have to match the Claude API's schedule. Partners set these dates for the platforms they operate. A developer running a deprecated model such as Claude Sonnet 4.5 on Bedrock should therefore not plan from Claude API dates, and should read the current retirement date on Amazon Bedrock's model lifecycle page.